Serving your own customers and serving your own organization start from different places: one path is for offering the product to customers, and another is for obtaining it for your organization's own use. Availability of the product, which is in beta, falls under your agreement with Anthropic, for instance the Service Specific Terms, the Commercial Terms of Service, or the Internal use only terms. The product is Enterprise Frontier Safeguards (EFS), Zero Data Retention for eligible organizations using Claude's most capable models.